A former sell-side associate, now learning to code, wants a chat agent to be able to say "go analyze these companies." He opens the file and looks for the place to write the analysis logic, but the stub has no room for it.

In the research-desk workshop for Claude Managed Agents (Anthropic's cwc-workshops repository), that is intended. TODO(workshop-4) in `src/lib/provision.ts` defines `dispatch_analysts`, a custom tool for the head-of-research agent. The definition has three parts:

- a name
- a description that tells the head *when* to use the tool
- a JSON schema with `tickers` and an optional `focus`

No implementation goes in the definition. The app's own server becomes the implementation later, in Act 5, when it answers the tool call. For now he writes the name, the description and the schema, and moves on.